**The `-agent-token-header` flag of `check-gateway`**

`-agent-token-header` is a flag of `cma-server check-gateway`, the self-hosted Claude Managed Agents command that sends valid and invalid agent tokens to an MCP gateway. An agent token is a short-lived JWT that the server signs to name an agent. The flag switches the header under test from `Authorization`, the default, to `Agent-Identity-Token`. A run covers one header only, so checking both takes two runs.

```bash
./cma-server check-gateway -config check-gateway.yaml -agent agent_011CYm1BLqPXpQRk5khsSXrs \
  -url https://mcp-gateway.example.com/tickets -agent-token-header
```